**Q: Minimum Claude Code version for signing in to an org run from the Enterprise Admin Console?**

It depends on how your organization signs you in to its provider:

| Setup | `claude` command version |
|---|---|
| Baseline | 2.1.336 or later |
| In-app Google sign-in | 2.1.340 or later |
| In-app Workforce Identity or Entra ID sign-in | 2.1.345 or later |

"In-app" means that Claude Code itself signs you in to the cloud provider. If you update and end up on an earlier version than you need, switch to the latest release channel, as described at https://code.claude.com/docs/en/setup#configure-release-channel. Anyone who uses the Claude Code extension for VS Code should update the extension as well as the command.